Amazon Bedrock is the only platform where the older computer use tool does not trigger an error on Claude Fable 5.2 or Claude Mythos 5.2. Anywhere else, declaring `computer_20251124` for either model produces a 400 error, even though Claude Opus 5 takes the same tool along with its beta header. To resolve the error, rework the agent loop for the newer toolset and declare `computer_toolset_20260801` in place of the old tool.